To stop an operation before it happens, approve a request automatically, intercept an action ahead of its execution or feed context to the agent, a Claude Code user can write a shell command and tie it to an event in the session. Once that event occurs, for example when a prompt is submitted or just before Claude writes a file, the command runs on its own. Claude Code calls such a user-made command a hook.